**I assume the Intuit Mailchimp plugin for Claude just writes marketing copy that I then have to design myself. Right?**

Not according to its Claude marketplace listing. The listing says that you provide your business goals and the Intuit Mailchimp plugin generates "a data-backed omnichannel strategy with ready-to-use layouts, not just the text." Omnichannel means that the campaign spans several marketing channels. So the described output includes layouts along with the wording.

The listing makes three further claims: that you go "from business goals to omnichannel campaigns in seconds," that the approach ensures brand consistency, and that it saves "hours of manual work." Those are the listing's own statements about speed and benefit.